An engineer inherits a ferry company's delay-notice writer that calls the Claude API over plain HTTP. The old code sends the credential one way, newer examples send it another way, and he wonders whether the service is about to break or needs both.

The Claude API takes a Developer API key, the secret created in the Claude Console, in either of two headers on a direct HTTP request. One is `Authorization`, where the key follows the word `Bearer`:

```http
Authorization: Bearer YOUR_API_KEY
```

The other is `x-api-key`, which is the legacy header and the one in his inherited code. It is accepted as an alternative, so the existing calls are valid. If he moves to `Authorization`, he removes `x-api-key` in the same change, because a request should carry only one of the two.